**A temporary folder is the wrong place for the new release**

Since an upgraded self-hosted Claude Managed Agents stack on Docker Compose keeps running from wherever its archive was placed, choose a directory that will stay. Before extracting there, look at your umask. If it is more restrictive than `022`, the new stack won't start, and the remedy is to run `umask 022` first.